A network engineer at a manufacturing plant, Sofia, opened the firewall to the company's Foundry address only. Her colleague now asks which other outbound hosts employees need in order to log in to Claude with their work accounts.

Entra ID sign-in in Claude Desktop on 3P with Microsoft Foundry reaches `login.microsoftonline.com` in addition to the Foundry endpoint, which the app constructs as `<resource-name>.services.ai.azure.com`. Both hosts need network egress.

Sofia doesn't have to assemble the list by hand. The in-app configuration window, opened from **Developer > Configure Third-Party Inference…**, has an **Egress** section that includes both hosts automatically when `inferenceFoundryResource` and `inferenceFoundryTenantId` are set.

If the plant later routes requests through a gateway that it operates in front of Foundry, the gateway's host replaces the resource host in the **Egress** section.